Only the message list grows between turns when Python code holds a conversation with the Claude API's beta advisor tool. The executor model (`claude-sonnet-5`), the advisor definition (`claude-opus-5-6`), `max_tokens` and the beta header stay the same. After a reply, add the full assistant content with its advisor result blocks, add the user's next message, and call `client.beta.messages.create` again.

```python
client = anthropic.Anthropic()
tools = [{"type": "advisor_20260301", "name": "advisor", "model": "claude-opus-5-6"}]

def send(messages):
    return client.beta.messages.create(
        model="claude-sonnet-5",
        max_tokens=16000,
        betas=["advisor-tool-2026-03-01"],
        tools=tools,
        messages=messages,
    )

messages = [{"role": "user", "content": "Design an LRU cache in Go."}]
response = send(messages)

messages.append({"role": "assistant", "content": response.content})
messages.append({"role": "user", "content": "Make it safe for concurrent use."})
response = send(messages)
```